**An alert when a Claude Code background session finishes or fails**

Success and failure of a background session share a single notification type in Claude Code. To run a command, such as a desktop alert, in either case, give a `Notification` hook the matcher `agent_completed`. Keep agent view open if you depend on this alert, because Claude Code doesn't fire it when agent view is closed. Since one name covers both outcomes, the alert by itself means the session is over, not that it succeeded.